**Design Note: Introducing Claude Skills to an Organization**

This note covers access, trust, and visibility for a team adopting Skills in the Claude apps. A Skill is a folder of instructions, scripts, and resources that Claude loads for a specialized task.

**Access depends on the plan.** An organization on a Team plan has the feature enabled by default at the organization level. An organization on an Enterprise plan has a setup step first: its Owners must make sure that Code execution and Skills are both enabled in Organization settings, and individual members cannot access Skills before that is done.

**Trust depends on the author.** Anthropic's built-in Skills, which include enhanced creation of Excel, Word, PowerPoint, and PDF files, are tested and maintained by Anthropic. Custom Skills are written by users or organizations for their own workflows, for example a brand voice review process or the organization's data analysis steps. Since a Skill can include executable code, two practices apply to custom ones:

- Install custom Skills only from trusted sources.
- Before using a custom Skill obtained from an external source, review its contents to understand what it does.

Suppose a team member receives a Skill for formatting meeting notes from someone outside the company. The member should first decide whether that source is trusted, and then read through the Skill's contents before putting it to use.

**Visibility depends on sharing.** Uploading a custom Skill does not expose it to coworkers. Colleagues see it only after the person who uploaded it shares it, so a Skill intended for the whole team needs that additional step.